During a test of an apartment utility-setup agent, a tester plants text asking it to open an address that begins with `file:`. The browser complies and displays a local file, although the machine's firewall blocks nearly all outbound traffic.

The agent uses the browser toolset, in beta in Anthropic's Python and TypeScript SDKs, and the SDK doesn't check a URL's scheme. That job belongs to the driver, the code that operates the browser. A `file:` URL lets Claude read files on the browser host. A `javascript:` URL runs script in the current page, even when `javascript_exec` is off. Egress rules, the network's limits on outbound traffic, stop neither of them.

The fix is to refuse every scheme the driver isn't meant to open, including `file:`, `javascript:`, `view-source:`, and `data:`. Most drivers need only `http` and `https`.